A technical writer has been asked to give her team's scattered troubleshooting notes a consistent shape, so that someone paged at night can find the next step quickly. One model is the fictional card-declines triage reference in Anthropic's `anthropics/oncall-kit` repository, an example guide for diagnosing one type of incident. It has five sections: Symptoms, First checks (in order), Correlation table, Known causes and Escalation. The table uses this header:

```
| If you see | And | It usually means | Then |
```

Each row ends with how often the pattern was seen and which incidents back it, for example *(seen 3×: INC-315, 329, 351)*, so a reader can trace a claim to the incidents behind it. Known causes points to a tag in `lessons.md`, here `#card-declines` with 14 entries. All incidents and counts in the example are sample data.